The protocol version that a Model Context Protocol (MCP) client and server negotiate decides whether Roots, Sampling and Logging remain usable after their removal from the specification. Settling on a release that has dropped the features means losing them. Settling on an earlier release that still contains them keeps them available, by way of that release's schema. This post-removal behavior was spelled out in SEP-2577, created on 2026-04-14.